**`nbf` and rollbacks**

`nbf` is a claim that self-hosted Claude Managed Agents adds to agent tokens once you upgrade from 0.17.0 or earlier. Its value is 15 seconds before `iat`. Two rules follow for services that verify these tokens. Count any lifetime limit from `iat`. Leave `nbf` optional for as long as a rollback might happen, since the old release doesn't send the claim.